**Q: Need the granular scopes for basic create, read, update and delete on Zoom groups.**

According to the granular OAuth scopes reference in the partner-built Zoom plugin (anthropics/knowledge-work-plugins), the five core group endpoints map like this, and each scope takes either an `:admin` or a `:master` suffix:

| Endpoint | Scope base |
|---|---|
| Create a group | `group:write:group` |
| Get a group | `group:read:group` |
| List groups | `group:read:list_groups` |
| Update a group | `group:update:group` |
| Delete a group | `group:delete:group` |

The base alone is not a listed scope, so deleting a group appears as `group:delete:group:admin` or `group:delete:group:master`. Creation uses the verb `write`, and listing has its own `list_groups` scope separate from getting a single group.